# Worked Example: Mapping a Livestreamed Zoom Meeting to Classic Scopes

Suppose a developer is building an app that creates a user's Zoom meeting, livestreams it and controls it while it runs. Each step can be matched to a classic OAuth scope, meaning a named permission, using the reference in the Zoom plugin for Claude (`partner-built/zoom-plugin` in `anthropics/knowledge-work-plugins`), which draws on Zoom's developer docs.

**Setting up the meeting.** Create a meeting, Update a meeting and Create a meeting's invite links are associated with `meeting:write` ("View and manage your meetings"). So are Update meeting status, Delete a meeting and Create a meeting template from an existing meeting. An app working across all users' meetings would look to `meeting:write:admin` ("View and manage all user meetings"), which lists the same APIs.

**Checking what exists.** Get a meeting, List upcoming meetings, Get meeting invitation and Get livestream details are listed under `meeting:read` and `meeting:read:admin`. Those two scopes also hold List meetings, List meeting templates, Get meeting's token, Get a meeting survey and the reads for registrants, registration questions and polls.

**Obtaining the streaming token.** Get a meeting's join token for live streaming has dedicated scopes: `meeting_token:read:live_streaming` and `meeting_token:read:admin:live_streaming`. Each is described as "View live streaming meeting token information".

**Running the session.** Update a livestream and Update livestream status fall under the two write scopes. The same holds for Use in-meeting controls, Update a live meeting message, Delete a live meeting message, Add a meeting app, Delete a meeting app and Update participant Real-Time Media Streams (RTMS) app status.

For one user's own meetings, these steps map to three scopes:

```
meeting:read
meeting:write
meeting_token:read:live_streaming
```